# Defining a tool by value in a system message (Claude Messages API, beta)

The Messages API accepts a message with `role: "system"` partway through `messages`, and that message can change which tools Claude may call. A `tool_addition` block in its `content` offers a tool from that point onward, and it can identify the tool in two ways. By reference, the block names something already declared in the top-level `tools` array. By value, the block carries the complete definition itself.

Definition by value is in beta behind the `inline-tools-2026-09-15` header. The header is accepted on the Claude API, Claude Platform on AWS, Claude Models on Google Cloud (Anthropic managed) and Microsoft Foundry, for models that support mid-conversation system messages, such as `claude-opus-5-6`. It serves two situations: nobody knew about the tool when the conversation began, or the tool's schema changes later.

The block's `tool` field holds an object of type `tool_definition`, and its `definition` field holds whatever could be an entry in `tools`. A custom tool qualifies, and so does an Anthropic-defined client or server tool, apart from computer use and browser use during the beta. The usual settings come along, `cache_control` and `defer_loading` among them.

Prompt caching is the reason to work this way. The `tools` array comes first in the cached prefix, so editing it invalidates the cache for the whole conversation. Appending a definition touches neither `tools` nor any earlier message. The cache still hits, and the appended message is the only new input to process. One case is an exception: when `tools` has no non-deferred tool (one declared without `defer_loading: true`), the first inline definition costs a full cache miss.

Reference-based additions and removals work under the same header, which makes `mid-conversation-tool-changes-2026-07-01` unnecessary on a request that already sends `inline-tools-2026-09-15`.